Order matters when one Claude API request trims both earlier reasoning and older tool output. Context editing (beta, header `context-management-2025-06-27`) lets the two kinds of clearing run together, each as its own object in a list, and the object for thinking has to come before the object for tool results. In request terms, the list is `context_management.edits`, its first entry must be thinking block clearing (`clear_thinking_20251015`), and tool result clearing (`clear_tool_uses_20250919`) goes after it.